An invoice scanning service charges small shops per processed document. Its developer builds a cost model on the assumption that a Claude request is free whenever it fails to produce usable data, so only successful extractions appear in her spreadsheet.

That assumption isn't safe. Structured outputs on the Claude API make Claude's responses follow a JSON schema, sent in `output_config.format` for JSON outputs. In rare cases Claude isn't able to match the schema, and the request might still be billed.

She adjusts the model so that a schema mismatch counts as a possible cost, and so that any retry her service sends is entered as another request. To see when a mismatch happens, her code checks the stop reason before parsing. On models later than Claude 5.5, a stop reason can indicate that a response didn't match the schema.